**Recording how a playground entry was made**

Four things document the making of an entry in Anthropic DevRel's claude-code-playground repository on GitHub. The author names the model(s), gives the exact prompt(s) either in the README text or in a `prompts/` folder, and describes the iterations, meaning the attempts, failures and changes along the way. A session transcript is linked when sharing it is possible, and when it is not, the author has to give the reason. In `_template/README.md`, these four items sit under the heading "How it was built".